A logistics dashboard lists the route-planning jobs handed to an agent. The developer invents her own identifier and timestamp for each goal she submits, yet she would like values that come from the platform.

Claude Managed Agents (beta) provides both. Each goal is an outcome, a task and rubric sent to the session as a `user.define_outcome` event. After it is sent, the event is echoed back on the session's event stream with two additions: a server-assigned `outcome_id` and a `processed_at` value.

Her backend reads the stream through `sessions.events.stream`, picks out the echoed `user.define_outcome` event, and stores both fields on the job record. The grader's events, such as `span.outcome_evaluation_start` and `span.outcome_evaluation_end`, also carry `outcome_id`, so the dashboard can match grading progress to the right job.